While clicking through a sample online store, a merchandising manager notices that the listing for a 54-piece wooden block set shows a generic photo of blocks with no maker's name on it. He asks a colleague whether the photo is wrong and should be swapped for the actual item.

No actual item exists to photograph. The store is the retail storefront in the anthropics/commerce-agents GitHub repository, and its ACME products are fictional. The `IMAGE-CREDITS.md` file in `examples/retail/storefront-web/public/products/` explains that the images "illustrate the *category* of each fictional ACME product" and do not depict the fictional products themselves. They were also curated so that no real brand, logo or identifiable person appears.

The photo he saw, `AR-1401.webp`, is a rawpixel image under the CC0 1.0 public-domain dedication. It stands for the kind of product that the ACME Playroom Stacking Wooden Block Set (54 pc) would be.